**Q: I want a Claude Code routine to refresh an artifact on a schedule. Won't it stall asking permission every time it updates the page?**

Not for an artifact that you can edit, with some exceptions. Claude Code 2.1.275 (September 17, 2026) changed routine runs, both scheduled ones and those started with Run now, so that they could save data to such an artifact and republish its page without asking.

Three cases still ask:

- The artifact is public.
- The artifact is being published for the first time.
- The action is a delete.

So a routine that updates an already published, non-public artifact where you have edit access proceeds on its own, while one that creates a new artifact asks at its first publish.